Thread archiving in a Claude Managed Agents (beta) workflow run has a deadline: the end of the run, which is one execution of an agent-written program. The server performs it, and it may act earlier, once a thread returns its result or the run finishes with that thread. A thread that is still running or waiting on your client gets stopped before it is archived. Afterward it stays in the thread list with status `terminated`. Clients don't need to archive these threads.